A QA tester finds generated code that calls a function no documentation mentions, written with complete confidence. She is about to log it as a search that returned the wrong entry. Lydia Hallie's July 7, 2026 article "Choosing a Claude model and effort level in Claude Code" describes it differently. When Claude confidently calls an API that doesn't exist, which is known as a hallucination, it is not a failed lookup. The weights, the numbers fixed during training that hold what the model knows, are producing a token sequence that looks plausible from training patterns. Tokens are the pieces of text that the model predicts one after another. The accurate description for the tester's report is a plausible-looking prediction of a call that does not exist.